# Worked example: one project in a multi-agent hierarchy

This illustration traces a hypothetical application build through the multi-agent hierarchical architecture described in Anthropic's 2026 Agentic Coding Trends Report. The later steps rest on the report's predictions for 2026.

**Step 1: the developer directs an orchestrator.** The orchestrator is the agent that coordinates the others. Its four duties are task decomposition, work distribution, result synthesis and quality control.

**Step 2: specialists work in parallel.** Each has a dedicated context. Specialist A covers architecture and design, Specialist B implementation and coding, Specialist C testing and validation, and Specialist D review and docs.

**Step 3: the team keeps track of concurrent work.** According to the report, running several agents together will require development environments that show the status of multiple concurrent agent sessions. It will also require version control workflows that handle simultaneous agent-generated contributions. New skills are needed as well, in task decomposition, agent specialization and coordination protocols.

**Step 4: the work continues over many sessions.** The report predicts task horizons of days or weeks, up from minutes, with periodic human checkpoints. Long-running agents are expected to plan, iterate and refine across dozens of work sessions. If a discovery changes the picture they adapt, if something fails they recover, and they maintain coherent state throughout the project.

**Step 5: the code is checked.** Under the report's forecast, agentic quality control becomes standard, with AI agents reviewing large-scale AI-generated output for security vulnerabilities, architectural consistency and quality issues that would overwhelm human capacity. Routine verification stays with the system. Genuinely novel situations, boundary cases and strategic decisions are escalated to people, who shift from reviewing everything to reviewing what matters.

**Step 6: results are combined.** The orchestrator synthesizes the specialists' results into integrated output.